# Questions and answers about the status and terms of the Anthropic SDK for Rust

**What license covers the SDK?**
The Anthropic SDK for Rust, the `anthropic` crate that connects Rust applications to the Claude API, is released under the Apache License, Version 2.0 (Apache 2.0).

**Does that license also cover calls to Claude?**
It does not. Your agreement with Anthropic governs use of the Claude API. The license applies to the SDK software, and the agreement applies to the service that the SDK talks to.

**Is the SDK's interface final?**
No. The SDK is pre-release software in public beta. Later development may introduce breaking changes, and your code may need updates when that happens.

**Who wrote the 0.0.x releases that carry the same crate name?**
Abdelhamid Bakhta (@AbdelStark) built versions 0.0.9 and below as a community SDK and later passed the name on to Anthropic. The crate that Anthropic maintains starts at 0.1.0 and has a different API. The community-built SDK is archived, although a project can go on using it with the dependency line `anthropic = "0.0.9"`.

**Where does the SDK look for my API key?**
A client created with `Client::from_env()?` reads the key from the `ANTHROPIC_API_KEY` environment variable.

**How do I request a feature or report a bug?**
File an issue in the `anthropics/anthropic-sdk-rust` repository on GitHub. The same channel takes suggestions and general thoughts about the Rust SDK.